Claude Duet, Anthropic's agent that acts for a user even while they are away, builds on two existing layers of protection. One is safety training in the Claude model itself, and the other is the set of safeguards in products like Claude Code and Claude Managed Agents. On top of these, Anthropic added new protections for working across a user's accounts and acting on their behalf. Anthropic traces the thinking to its 2025 framework for safe and trustworthy agents, which puts people in control and treats privacy and secure interactions as basic requirements.